**Q: Is it true that Rakuten had people who aren't engineers using Claude Code? That surprised me, given it runs in a terminal.**

It's true, and Rakuten's Yusuke Kaji counted the terminal as the enabler. Kaji, the General Manager of AI for Business, said in Anthropic's case study: "We asked non-engineers to use Claude Code as well." He explained that, thanks to the terminal interface, colleagues from non-technical roles can contribute to coding projects without directly editing code.

His claim about safety carried a condition: "With appropriate context and coding guidelines, Claude Code acts as a safety guardrail." According to the case study, widening the pool of contributors to technical projects has accelerated Rakuten's innovation velocity.